**Replacing an EFS key compared with replacing a bucket**

Encryption key replacement for Enterprise Frontier Safeguards (EFS, beta) on Claude Models on Google Cloud (Google managed) has two parts: create another key, then save it the way a new bucket is saved, signed in as an admin. One warning is shared with bucket replacement. Anthropic needs the replaced key for data that is already stored, so the platform keeps that key working until it expires.